BambooHR, once connected to Claude through its Claude marketplace listing, lets Claude handle time off in two ways. On the reading side, Claude can check who is out this week and how much PTO (paid time off) someone has left. On the acting side, Claude can submit time off requests and approve them. All of this happens under the access of the BambooHR user who connected.